Each conversation, not the whole application, is the unit of state for client-side refusal fallbacks in the Claude Go SDK. A chat server written in Go that runs many conversations with Claude Fable 5.2 (`claude-fable-5-2`) and uses the `lib/betafallback` middleware, which passes refused requests to another model, therefore has one state value per conversation. The type that holds it is `betafallback.BetaFallbackState`, and it reaches the middleware like this:

```go
state := &betafallback.BetaFallbackState{} // one per conversation
betafallback.WithBetaFallbackState(state)
```